`/project-health` is a command included in the Chameleon Control plugin for Claude, a read-only plugin for Chameleon customers in the European Union. The command produces a weekly health report, and each report covers one Chameleon project.

```
/project-health
```

The plugin also contains the Chameleon Control connector and the `control` skill.